To cap request size, a companion app for marathon training written in Python slices its history before each call:

```python
messages = messages[-N:]
```

Once a chat outgrows the window, the Claude API diagnoses `rolling_truncation`, kind `blocks_removed`. Preserved thinking ties each `thinking` block to the conversation before it, and the prefix check fails when the oldest turns have been dropped whole. The `prefix_diff.py` script prints `messages[0..k] removed`.

Tuning the window size will not repair this. Without the `compact-2026-09-04` beta, no client-side form keeps the thinking. With that beta, on-demand compaction keeps it, on the condition that the window summarizes old turns rather than only dropping them. Other routes are server-side compaction or context editing, simple compaction (a summary plus the new turn), or keeping the window and giving up the retained turns' thinking.